**Comparison: three audit records in "The AI-native SDLC playbook"**

"The AI-native SDLC playbook," written by Louis Claxton and published on claude.com on August 21, 2026, presents itself as a consolidation of many real best practices that Anthropic's Applied AI team carries out every day for customers. Among the practices it describes are three ways that work on running software can begin, and each one leaves a different record.

**A breached control band.** A deterministic detection step watches a metric such as the CI test failure rate, and Claude is invoked once a band is breached. The tier of the breach sets what Claude may do. The record here is a log in which invocations, findings and triage decisions carry a timestamp.

**A scheduled security scan.** Claude Security, the hosted form of scheduled scanning, was in public beta for Claude Enterprise organizations at publication. Every finding has a validation result and a confidence rating, and every dismissal has a reason. The playbook therefore treats the scan history as an audit record of what was found, fixed and consciously accepted.

**An incident raised in chat.** Claude Tag, then available in Slack, adds Claude to incident channels under its own identity, and anyone in the channel can guide and action the response. For this route the playbook names the channel itself as the audit trail. The request, the diagnosis, the human authorization and the fix all remain in the place where the incident was handled.

The playbook gives scan findings and the other work that Claude Tag picks up, such as tickets, the same onward path. A small, bounded fix goes through the pull request review gate. Anything larger is written up as an `intent.md` file, the format of the playbook's Stage 1, and starts at Plan.